# Five mistaken beliefs about threshold compaction on the Claude API

Threshold compaction (beta, header `compact-2026-01-12`) writes a summary into a `compaction` block when input reaches a token trigger. The beliefs below involve message threads, which are append-only stored conversations, and async tools, whose calls return results later.

**"Copying a running call's turns after the block carries the call into the new thread."** A thread started from the block keeps no record of running calls, so it can't accept their later results. Leaving the older messages before a summarized block fails differently: the create request is served but not stored as a thread, the response doesn't mention it, and each continue request gets a 404 error.

**"After an empty summary, a retry needs a new `previous_message_id`."** The API stored nothing from the triggering request, so an identical request with the same `previous_message_id` is correct. It can fail again, for instance with `tools` present, and after a `"refusal"` the other recoveries are preferred.

**"Messages kept for a running call stay forever."** They can go at a later block that has a summary and had no call running. Dropping them also undoes any `tool_addition` or `tool_removal` block they held.

**"The edit is unnecessary once the summary exists."** On a thread, a request containing a `compaction` block without the `compact_20260112` edit returns a 400 error. So does the edit on Claude Opus 4.5, Claude Sonnet 4.5 or Claude Haiku 4.5, which lack threshold compaction.

**"The block can sit anywhere in the thread's request."** It goes in an `assistant` message with no messages ahead of it, and a final `assistant` message may hold nothing besides the block. Otherwise the API might not store the request, and the next continue request returns a 404 error.